**Choosing a follow-up after Claude has built your personas**

Once Claude has analyzed customer research and produced an interactive persona artifact (a clickable explorer of customer types and their journeys), the same conversation can continue in several directions. The right follow-up depends on who needs the result and which decision is waiting.

**Executives need the findings and will read them on their own time.** Ask for a written report. Claude converts the interactive visualization into a narrative document with findings and implications spelled out, so nobody has to click through the artifact. A suitable prompt: "Create a written report from your analysis that I can share with our executive team. Include the behavioral segments you found, what each segment needs, journey friction points, and specific recommendations for our product roadmap."

**The product team must decide which customers to focus on.** Ask about revenue. Claude can identify the segment with the greatest revenue potential under an optimized experience, along with the specific changes involved. A suitable prompt: "Which segment represents the biggest revenue opportunity if we optimized the product experience for them? Walk through what we'd need to change."

**The team wants something it can act on immediately.** Ask for quick wins, meaning changes that reduce support volume and improve the experience of the biggest customer group. A suitable prompt: "For the largest segment, pull the most common support ticket themes and show me which product changes would eliminate the top three issues."

The last two prompts pick their segment differently. The revenue prompt asks Claude to choose a segment by its financial upside. The quick-wins prompt starts from the segment that is largest and works from its support tickets.